**Using a remote MCP server without writing a client**

*I thought connecting Claude to an MCP server always meant building my own MCP client first. Is that still required?*

Not for remote servers. MCP stands for Model Context Protocol, and the Claude API includes an MCP connector that links the Messages API to remote MCP servers with no separate MCP client on your side. The connector is grouped with the server tools, the category that runs on Anthropic's infrastructure and needs no handler code in your application. Note the word remote: those are the servers the connector is for. Building your own client remains an alternative, and the Model Context Protocol project has a guide to doing so.